**Where the output goes when `--transform` finds nothing after a create**

`--transform`, the `ant` CLI flag that applies a GJSON path to a Claude API response, is evaluated after the request has been sent. If the path matches nothing in the response body of a create or change command, stdout stays empty, stderr receives both an error and the body, and the exit code is 1. The resource has still been created or changed.

```bash
ant beta:agents create --name "My Agent" \
  --model '{id: claude-opus-5-6}' --transform no_such_field
```

Here the agent (a beta resource) exists despite the failure.